Stale gold answers are a task design hazard listed under "staleness" in Claude Platform's eval health checklist. A gold answer is the reference that a grader compares model output against. The hazard affects cases tied to live facts, and the checklist gives four examples: prices, dates, API responses and library versions. For such cases the auditor asks when the gold answers were last verified. If the key has fallen behind, a model whose answer is correct today is marked wrong.